For supporting material on Zoom Virtual Agent, the partner-built Zoom plugin for Claude (in Anthropic's anthropics/knowledge-work-plugins repository) includes files on common drift and breaks, environment variables, samples validation, versioning and drift, high-level scenarios, and architecture and lifecycle. They come with the plugin's `build-zoom-virtual-agent` skill. Anyone who needs a preflight check or a debugging pass can use the same skill's 5-minute checklist, which is kept in a file named `RUNBOOK.md`.